U.S. statutes, regulations, rules and case law can be searched from within Claude, along with indexed decisions from two agencies, the Equal Employment Opportunity Commission (EEOC) and the National Labor Relations Board (NLRB). A user with a question about a U.S. regulation, or one looking for an indexed NLRB decision, can have Claude run that search through Paxton Legal Research, the connector that Paxton lists in the Claude marketplace.